Before producing code, tests or documentation, an agent can first understand the requirements, read existing code, docs or tests for patterns, and design a structure. Only at the fourth step does it generate content, after which it validates the result and documents it. This six-step sequence, written for an agent cast as an expert engineer, is the Generation Process in Pattern 2 of `system-prompt-design.md`, part of the plugin-dev toolkit in Anthropic's `claude-plugins-official` repository.